`prod-inference` is a sample federation rule for Claude API Workload Identity Federation (WIF) that maps an AWS IAM role to an Anthropic service account. It matches the role `inference-worker` and the audience `https://api.anthropic.com`, uses the scope `workspace:developer`, and sets a token lifetime of 600 seconds:

```json
{
  "name": "prod-inference",
  "issuer_id": "fdis_...",
  "match": {
    "subject_prefix": "arn:aws:iam::123456789012:role/inference-worker",
    "audience": "https://api.anthropic.com"
  },
  "target": { "type": "service_account", "service_account_id": "svac_..." },
  "workspace_id": "wrkspc_...",
  "oauth_scope": "workspace:developer",
  "token_lifetime_seconds": 600
}
```